Cells removed from a single-cell RNA-seq dataset are harder to recover than extra cells are to filter out later. Strict cutoffs also risk discarding rare yet viable cell types, along with healthy cells whose values are naturally extreme, and moderate differences in quality can be handled by modern normalization methods. These four considerations (reversibility, rare populations, biological variation and downstream robustness) explain why the default thresholds in `scverse_qc_guidelines.md`, from the single-cell-rna-qc skill of Anthropic's bio-research plugin, are deliberately permissive.